**Questions and Answers: Why Quora Chose Batches over Live Queries**

*What did Quora use?*
Quora, the user-based question-and-answer platform, used Anthropic's Message Batches API, which accepts a group of Claude queries and processes them asynchronously. Anthropic described the use in its announcement of October 8, 2024.

*For which tasks?*
Anthropic said Quora ran summarization and highlight extraction through the API, with the goal of building new features for end users.

*Who spoke for Quora, and what did he value?*
Andy Edmonds, a Product Manager at Quora, named two gains: cost savings and reduced complexity when running many queries that need no real-time processing.

*What was the alternative?*
Edmonds compared batching with running many parallel live queries. In his words, "It's very convenient to submit a batch and download the results within 24 hours, instead of having to deal with the complexity of running many parallel live queries to get the same result." He said this freed Quora's engineers to spend time on more interesting problems.

*Does the 24-hour figure match Anthropic's terms?*
It does. At launch, Anthropic said each batch would be processed within 24 hours, though often much quicker, and that a batch could contain as many as 10,000 queries.

*How large is the batch discount?*
Anthropic prices the Message Batches API at 50% below standard API calls. The discount applies to input tokens and to output tokens.